**Q: After calling `extractFromBunfs()` I looked in Claude Code's temp root for the extracted CLI, like I always have, and it isn't there. Where did it go?**

It moved in version 0.3.309 of the Claude Agent SDK for TypeScript. That release changed `extractFromBunfs()` to extract the embedded CLI into its own per-user temp directory instead of Claude Code's temp root. The directory is named `claude-agent-sdk-<uid>`, or `claude-agent-sdk` on Windows. Update any script that still points at the old location.

Version 0.3.309 also changed how an earlier extraction is reused. `extractFromBunfs()` keeps an already-extracted file only when its bytes match the embedded binary. If they differ, it replaces the file.